**Q: Where's the setting for letting two QA engineers into a Sign in with Claude app that isn't published yet?**

Open the OAuth app in the Claude Console, go to its **Settings** tab, and find **Test users**. For each engineer, type the email address of their Claude account and click **Add**. Finish with **Save changes**.

The list holds up to 10 people. Each address has to match the Claude account's address exactly, apart from letter case, so `name+test@example.com` and `name@example.com` count as two different addresses. Colleagues go through the same steps as outside testers, and only the app's creator is on the list automatically. Sign in with Claude is in beta, so its behavior can change.